Pathway questions have two matching resources: Reactome for biological pathways and KEGG for pathway and disease information. Protein-protein interaction networks are in STRING, protein families and domains in InterPro, and associations between targets and diseases in OpenTargets. These third-party research tools and APIs become usable by Claude through a desktop extension in the Claude Desktop App called ToolUniverse, which acts solely as an integration platform for them.